Asking a Compliance API list endpoint for more than its maximum leads to HTTP 400 with type `invalid_request_error`, and the message states the ceiling. A response of `limit: Input should be less than or equal to 1000` tells the client that this particular endpoint accepts at most 1000. Ranges are set per list endpoint on Claude Platform's Compliance API, so the figure should be read from the message or from that endpoint's parameter constraints. The parameter to correct is `limit`.